Two conditions must be true together before a reply from a Claude-powered support agent keeps information that identifies a person. First, including it has to be explicitly required. Second, including it has to be authorized. In every other case the information should be taken out of the response. Among the input and output guardrails that Anthropic recommends for customer service chatbots, this one is called removing personally identifiable information (PII).